An IT administrator, Graham, reviews what goes into his company's shared project template. A developer has added several folders of agent instructions, and Graham wants to know how much of that text an agent reads when someone merely opens a chat.

The folders are Agent Skills, each containing a `SKILL.md` file, and the first stage of their use is called discovery. When a chat session starts, the agent scans the default skill directories, which in VS Code with GitHub Copilot means `.agents/skills/`. From each skill it reads only the `name` and `description`, just enough to know when the skill might be relevant. For the `roll-dice` skill, that is:

```markdown
name: roll-dice
description: Roll dice using a random number generator. Use when asked to roll a die (d6, d20, etc.), roll dice, or generate a random dice roll.
```

The body of instructions loads later, when a request matches the description.